**Who retries a call that was rate limited?**

The server does, at a later time. Until that second attempt, the thread that holds the script makes no other progress. A developer who sees a thread go quiet in this way may be looking at a rate limit on the organization's sessions, which is how Claude Managed Agents handles such a limit for a script's call when async tools (beta) are in use.